**My Claude Code CI job seems to ignore `--allowedTools`. IT applies managed settings to our runners. Related?**

It can be. When a runner carries Claude Code managed settings with `allowManagedPermissionRulesOnly`, Claude Code ignores `--allowedTools`. The tools your job needs then have to be allowed in the managed settings themselves.

Check for two related settings, since both affect a deployment pipeline:

- `allowManagedHooksOnly`: the PreToolUse hook that gates your release tools has to be defined in the managed settings.
- `allowManagedMcpServersOnly`: your MCP deployment servers have to be on the managed allowlist.

Each requirement applies only if the runner's managed settings include that particular option.